A learner who wants a different postmortem layout or content asks the coding agent to change `skills/postmortem-report/SKILL.md` (Part 4). Altering what the team already knows means editing `memory-seed/*.md` (Part 3). An investigator's briefing and what it returns are set in `prompts/investigator.md` (Part 2), and the commander's instructions in `prompts/commander.md` (Part 1). Each request comes after the part has passed, and the agent makes the edit in the named file. AGENTS.md lists these as the Optional changes of Anthropic's "Ship Your First Managed Agent" workshop.